Finding the right starting point for a print project often means seeing what is on offer first. A Print.com customer can explore ready-made presets from within Claude, page through all the products their account has access to, and open any item to see its details and its full list of configuration options per SKU, meaning per catalogue item. This browsing is provided by Print.com BV's Print.com connector for Claude.